**The GitHub tools in Claude Desktop on 3P stopped working after I switched networks. Do I need to set the connector up again?**

If the failures began with the network change, quit Claude Desktop and reopen it, which is the fix for this case. The built-in GitHub connector runs its own server, and that server holds on to whichever proxy the app resolved at the time the server started. Moving the device to another network doesn't update it, so the connector's tools can fail. To see whether a proxy was handed to the connector, look in `main.log` for a `[github-mcp] bundled server connected` line that lists `HTTPS_PROXY` under `envKeys`.